**Sign-in additions in the Claude Code VS Code extension**

The Claude Code VS Code extension gained two sign-in features in Claude Code 2.1.325 (November 13, 2026). One is a Console sign-in that does not create an API key. The other is a field for pasting the redirect URL while signing in to an MCP server from the panel, available in SSH, WSL and container windows.